**Fallback values in the Ruby `get_alerts` tool**

`get_alerts`, in the Ruby version of the Model Context Protocol (MCP) weather server tutorial, fills every required output field even when the National Weather Service omits it. `event`, `area` and `severity` fall back to "Unknown", while `description` and `instructions` have longer defaults. Two fields are renamed along the way: `area` comes from `areaDesc` and `instructions` from `instruction`. Here `data` is the service's parsed response:

```ruby
alerts = data["features"].map do |feature|
  properties = feature["properties"] || {}
  {
    event: properties["event"] || "Unknown",
    area: properties["areaDesc"] || "Unknown",
    severity: properties["severity"] || "Unknown",
    description: properties["description"] || "No description available",
    instructions: properties["instruction"] || "No specific instructions provided"
  }
end
```